**Claude Tag in direct messages and the assistant panel**

Claude Tag, the Slack beta for the Team and Enterprise plans, behaves differently in direct messages and the assistant panel than it does in channels. In those two places Claude carries the member's own account capabilities. The usage there counts against the member's own seat and that seat's limits. It is not drawn from the Claude Tag balance.